**Does Claude Opus 5.6 on Amazon Bedrock keep my prompts? I assumed retention was optional for every model.**

For this model it is required by default. Claude Opus 5.6 belongs to a group that Anthropic calls Covered Models, and these require 30-day data retention unless you qualify to use them with zero data retention.

On Amazon Bedrock, that means Claude Opus 5.6 runs only in a data retention mode that retains prompts and responses, such as `aws_review`. The exception is an account that Anthropic or AWS has confirmed can use Claude Opus 5.6 with zero data retention. If you need zero data retention, ask your account team whether you qualify.